**Q: A new hire can't sign in to Claude Desktop with a Claude API key, yet everyone who set up earlier is fine. We use `forceLoginMethod`. Connected?**

Yes. For third-party deployments, Claude Desktop v6.6395.0 (2026-11-17) changed first-time sign-in where Claude Code's managed settings, such as `forceLoginMethod`, restrict it. Someone who has no third-party setup yet can't use a Claude API key. That person also can't use Claude Console sign-in if the managed settings require another method.

The change affects first-time sign-in, which is why your existing staff see no difference: setups already in use keep working, and so do other providers.